**Q: I'm updating our internal list of vendor features, and each row needs a maturity level and a legal basis. What goes in the row for Claude's Enterprise Frontier Safeguards?**

Enter "beta" for maturity. Enterprise Frontier Safeguards (EFS), Anthropic's Zero Data Retention offering for eligible organizations that use Claude's most capable models, is a beta offering.

For the legal basis, enter your organization's agreement with Anthropic, since EFS is made available under it. Examples of such agreements are the Internal use only terms, the Commercial Terms of Service (https://www.anthropic.com/legal/commercial-terms) and the Service Specific Terms (https://www.anthropic.com/legal/service-specific-terms).